At Tomás's company, engineers reach Claude only through a cloud provider gateway set in their shell. His foreground Claude Code conversations worked, yet every request failed once he sent a conversation to the background or dispatched a new task from that shell.

This matches a bug that Claude Code v2.1.251 fixed. Before that release, a background session started from a shell authenticated only through such a gateway lost the endpoint and its auth-bypass flag from its environment. Version 2.1.251 began forwarding a gateway exported in the dispatching shell, such as `ANTHROPIC_VERTEX_BASE_URL` or `ANTHROPIC_BEDROCK_BASE_URL` with its auth-bypass flag, to the session's worker process. The forwarding happens under the same conditions as for `ANTHROPIC_BASE_URL`.

Tomás moves to v2.1.251 or later, exports the gateway variable and flag, and dispatches from that same shell through agent view (research preview) with `claude agents`.